The `TryPick` methods on `item.Result` reveal how a request in a Claude message batch turned out, where `item` is one entry from `client.Messages.Batches.ResultsStreaming` in the Anthropic C# SDK. There are four of them, one per outcome. `TryPickSucceeded` checks for a succeeded request and `TryPickErrored` for an errored one, while `TryPickCanceled` and `TryPickExpired` cover canceled and expired requests.

```csharp
if (item.Result.TryPickSucceeded(out var ok))
{
    Console.WriteLine($"{item.CustomID}: succeeded");
}
```